A subtitle translation service routes jobs to different Claude models and quotes customers a price up front. Its estimator assumes reused prompt text always costs one tenth of normal input, and the quotes come out too high for some models.

That reuse is prompt caching, and its cache hits and refreshes have no single price across Claude models. The multiplier on base input depends on the model:

| Multiplier | Models |
| --- | --- |
| 0.025x | Claude Fable 5.2, Mythos 5.2, Fable 5.1, Mythos 5.1 |
| 0.05x | Claude Opus 5.6, Opus 5.5, Sonnet 5.6, Sonnet 5.5 |
| 0.1x (standard) | All other models |

The estimator needs a per-model lookup. On Claude Opus 5.6, $4 per million input tokens means a $0.20 cache hit, not $0.40. On Claude Fable 5.2, $8 base input also gives $0.20, rather than $0.80.